Tomasz has two years of sales records for his hardware store and is planning his winter order of ice melt. He wants last winter's pattern reflected in the quantity.

Because he has more than the required 400 days of history, the inventory-planner skill in Anthropic's Small Business plugin lets Claude compute the adjustment. Its seasonality reference says to compare the upcoming planning window against the same calendar window last year, either per item or per category:

```
seasonal_factor = units_sold(same window, last year) ÷ units_sold(trailing 28d, last year)
```

The numerator is units sold in the matching window a year ago. The denominator is units sold in last year's trailing 28 days.

Claude is told to apply the factor in two places. One is the sizing velocity, which is the 28-day sales rate. The other is the stockout velocity, when projecting into the season.